**I've always pulled values out of API output with grep and sed. Any reason not to do that with Claude API responses in my bash script?**

Yes: use `jq` instead. The Claude API returns JSON, and a JSON string can contain any character. Regex parsing with `grep` or `sed` breaks on quotes, on escapes and on multi-line content. `jq` extracts fields from the JSON response by their path, which avoids matching patterns against raw characters. With a Messages API response saved in a shell variable called `response`, these commands read a field and the text:

```bash
stop_reason=$(echo "$response" | jq -r '.stop_reason')
echo "$response" | jq -r '.content[] | select(.type == "text") | .text'
```

The first line stores the stop reason, and the second prints every text block.